**Auto mode's check on Cowork shell commands**

Auto mode's check became a step that Cowork tasks wait for before each shell command in Claude Desktop v5.1231.0 (2026-11-10), on third-party (3P) deployments. The wait usually amounts to one more request to the provider. A command does not run if the check blocks it, and it also does not run if the check cannot check it.